**Q: I'm reading `marketplace_created` events from the Claude Compliance API. I assume `default_installation_preference` overrides every plugin in the marketplace and is always filled in. Correct?**

Neither assumption holds. On a `marketplace_created` activity from `GET /v1/compliance/activities`, the `default_installation_preference` field reports the default that the organization marketplace was created with. That default applies only to the marketplace's plugins that have no installation preference of their own. The value is one of `required`, `auto_install`, `available` or `not_available`.

The field is also optional. It is typed as an optional string or null, and it is absent when no default was set at creation. Read a missing value as "no default was set" instead of assuming one of the four preferences.